**I'm building a report of who got promoted or demoted inside our Claude Platform workspaces. Does the feed give before and after roles?**

It does, through the `platform_workspace_member_updated` activity in the Claude Compliance API (`GET /v1/compliance/activities`). Each record names the member in `user_id` and the workspace in `workspace_id`, and may include an `updates` array. Every item in that array has three parts: `type`, which names the member field that changed, and the strings `previous_value` and `current_value`. The `type` is either `workspace_role` or `unspecified`. For your report, keep the items whose `type` is `workspace_role` and compare the two values. Since `updates` is optional, handle records that arrive without it.